`clear_at` with the value `"next_user_message"` turns a `role: "system"` entry in the `messages` array into a turn-scoped system message. The Claude API clears such an entry as soon as a later user message exists, and from then on the model does not see it. The feature is in beta, so the request needs the beta header `mid-conversation-system-clear-at-2026-08-21`. In Python, with `BATCH_NUDGE` as a string holding the instruction text, the entry looks like this:

```python
{"role": "system", "content": BATCH_NUDGE, "clear_at": "next_user_message"}
```